**Scheduled task: brand skill re-sync**

A scheduled task keeps a brand skill such as /on-brand current in Claude Cowork. Ask Claude to set one up, or open Scheduled in the sidebar. An example prompt:

```
Set up a scheduled task for Mondays at 9am: re-read Brand / System-Source and the Figma library and rebuild /on-brand, then give me a short changelog of what the skill now enforces differently.
```

Each week Claude drafts an update to the skill and reports what it changes. If the task uses a folder on your computer, keep the computer on and awake with the Claude desktop app open.